# Briefing: `BetaMessageDeltaUsage`

**What it is.** `BetaMessageDeltaUsage` is a usage object in the beta Messages API of the Claude Platform. Its token counts are cumulative.

**Token counts.** Three input-side fields can each be a number of at least 0 or null: `input_tokens` (input tokens used), `cache_creation_input_tokens` (input tokens used to create the cache entry) and `cache_read_input_tokens` (input tokens read from the cache). The `output_tokens` field is a number giving the output tokens used.

**Breakdowns.** The `iterations` field, of type `BetaIterationsUsage` or null, splits token usage per sampling iteration, with each entry carrying its own input and output counts and cache statistics. The `server_tool_use` field, of type `BetaServerToolUsage` or null, gives the number of server tool requests.

**Output categories and billing.** A further field, `output_tokens_details` (`BetaOutputTokensDetails` or null), divides output tokens by category. It is a read-only decomposition meant for observability. One use is seeing how many of the billed output tokens were spent on internal reasoning, which may have been summarized before being returned. Billing rests on `output_tokens`, which stays the inclusive and authoritative total.

**Fallback credit.** A request can present a `fallback_credit_token`, and the `fallback_credit` field (`BetaFallbackCreditUsage` or null) reports the outcome. The conditions are these:

- A response to a non-batch request that carried the token always includes the field, in either redemption mode.
- In all other cases the field is absent.
- Batch items accept the token but ignore it, and they carry no outcome object.